Careful about her records, a grant-writing consultant named Elise wants to know two things before linking her business software to Claude: what could be removed, and what could be looked up.

The tool list for the Bonsai plugin for Claude answers by name. Six tools are for deletion:

```
destroy_invoice
destroy_invoice_item
destroy_note
destroy_note_link
destroy_project_budget
destroy_task
```

Five tools are for reading:

```
get_company
get_doc
get_note
get_task
list_board_groups
```

The deletion names refer to invoices, invoice items, notes, note links, project budgets and tasks. The read names refer to companies, docs, notes, tasks and board groups. Elise can compare these with the records she keeps in Bonsai, the CRM and business tool for freelancers, solopreneurs and consultants, before choosing "Add to Claude" on its marketplace page.